**Q: I assumed the four Claude auth methods were also how you automate things like adding members. Wrong?**

Yes, those are two different jobs. CLI sign-in, Workload Identity Federation, App Attest, and Developer API keys are the options your code chooses among when it needs to call Claude, for instance to send a message. They apply to accounts and organizations in the Claude Console at `platform.claude.com`.

Managing the organization itself, such as inviting members or reading usage, is handled separately through Admin API keys and tokens. An Admin API key works with the APIs that manage and report on an organization, including the Admin API and the Compliance API, and it can't be used to call Claude.